# Troubleshooting: a `/workspace` volume disappeared after unpausing (Docker Compose)

**Applies to:** self-hosted Claude Managed Agents deployed with Docker Compose.

**Symptom.** An agent was paused for a long stretch. Shortly after it was unpaused, the `/workspace` volume of one of its sessions, which holds the session's files, no longer existed. On Docker Compose, that volume is named `<project>-ws-<session-id>`.

**Likely cause.** A pause doesn't necessarily stop the idle clock. Idle time can keep counting while the agent is paused, so the session may have passed its idle limit in the meantime. The stack runs a check hourly or at a restart, and the first check after the unpause can delete a volume that is past the limit.

**What to inspect.** Open `.env` and look at `CMA_SANDBOX_WORKSPACE_KEEP`, which sets the idle limit. The default is 7 days. Compare the limit with how long the session sat idle, counting the time spent paused.

**Other explanation.** Look at the session's state. If it was terminated, archived, or deleted, the pause never protected its volume, which could have been removed at any time.

**Prevention.** Reset the idle time before the next unpause. Acting as an administrator, send an update session request with no changes to each session that is idle or `paused`. Wait until the agent's status reads `paused` rather than `pausing`, and send those requests just before the unpause request.